`OTEL_LOG_RAW_API_BODIES` makes Claude Code emit Anthropic Messages API request and response JSON as `api_request_body` and `api_response_body` log events. With `1`, bodies appear inline and are truncated at the content limit. With `file:<dir>`, untruncated bodies are written to disk and the event carries a `body_ref` path instead. The variable is disabled by default, and bodies can include the entire conversation history. It works from the shell, user settings, or managed settings; project and local settings are ignored.

```bash
export OTEL_LOG_RAW_API_BODIES="1"
claude
```